# Glossary for newcomers to Claude's Messages API

**Messages API.** Anthropic's interface for direct model prompting, served at `/v1/messages` and suited to custom agent loops and fine-grained control. Every Claude model is available through it. It is eligible for HIPAA readiness and for zero data retention, although the zero data retention eligibility carries restrictions for Covered Models.

**Image block.** An entry in a message's `content` list that holds a picture. It is marked `"type": "image"` and contains a nested object named `source`.

**Source type.** The `type` value inside an image block's `source` object. It tells the API how the picture is supplied and takes one of three values: `base64`, `url` or `file`. It is separate from the block's outer `type`, which is `image` in all three cases.

**`file` source.** The source type for a picture that was uploaded through the Files API. The image block references that upload.

**Structured outputs.** The feature that makes Claude's response follow a schema, producing JSON that is guaranteed to validate against it. A system prompt can also describe an output format, but an instruction there does not guarantee how the response starts, so code must check the text.

**Browser use tool.** A tool through which Claude can move between webpages, read their contents and interact with them. The developer runs the browser in which this happens.

**How the entries relate.** A `url` image source and the browser use tool both involve web addresses but serve different needs. The first hands Claude a picture to read as part of a request. The second lets Claude operate on webpages.